**Q: We enabled prompt caching for the shared prefix of our Claude API requests, but conversations hit the context limit at the same point as before. Did we misconfigure it?**

Nothing in that symptom points to a misconfiguration. Prompt caching changes what you pay for the tokens in a cached prefix. It does not change whether they count, so the prefix occupies as much of Claude's context window as it did uncached. Room in the window is a separate problem with separate tools. Server-side compaction, in beta for Claude 4.6 and later models and Claude Mythos Preview, summarizes earlier conversation so it can continue past the limit. Context editing can clear old tool results or manage earlier thinking blocks.